**Python newbie: my script died mid-stream before I ever touched the tool arguments. How do I recover?**

*Claude Python SDK, tool has `eager_input_streaming` set.*

With that setting the API streams tool input unvalidated. If the JSON cannot be parsed at all, the SDK raises `ValueError` from the stream iterator, ahead of your own code. Wrap the entire `with` block:

```python
for attempt in range(3):
    try:
        with client.messages.stream(...) as stream:
            message = stream.get_final_message()
        break
    except ValueError:
        if attempt == 2:
            raise
```

The `tool_use` block never completed, so there is no `tool_use_id` to answer with an error result. Re-issue the request instead, with a cap on retries (three attempts here is only an example). Many malformed inputs raise nothing and arrive truncated, so schema validation and the `stop_reason == "tool_use"` check remain necessary.